A field engineer wrote a set of instructions on her office desktop that teaches Claude how to format site visit reports. On a trip she opens Claude Desktop on her work laptop, asks for a report, and finds the instructions aren't there.

Nothing was lost. In Claude Desktop for Claude for Government, those instructions are a skill, and skills that a user creates or uploads are stored on the device where they were added. They are available only on that computer unless the user moves them to another one. Her report skill is still on the office desktop, and to use it on the laptop she has to move it there.